An HTTP 403 on a plugin archive download may carry the code `sandbox_egress_restricted`, while an HTTP 400 may carry either `cmek_key_disabled` or `cmek_key_network_blocked`. These codes come in addition to the general HTTP errors that any method can return. A client calling Download Plugin Version Archive in Anthropic's Plugins API (Claude Enterprise only) finds them in the response body at `error.details.error_code`.